A developer whose `/login` command in Claude Code refuses a new cloud gateway sign-in may be on a machine with a broken managed setting, meaning a value the organization deployed. This refusal occurs when the highest managed source on that machine supplies an invalid `gatewayInternalNetworks`. New gateway sign-ins on that machine stay refused until an administrator corrects the value in that source.